**Dropping `web_search` from a follow-up request too early**

A Claude API response leaves a `web_search` call without a result block, so the server tool is still waiting. The application then trims `web_search` from its next request, and the request fails. Restoring the earlier `tools` array fixes it, along with the earlier `mcp_servers` when the waiting tool is an MCP tool. You can recognize this case when `was found without a corresponding ... block` ends with ``but no `<name>` tool was provided`` or `is not available after the last message`.